**`id` versus `version_id` in Claude API artifact metadata**

`id` and `version_id` are separate string fields in the response of the Claude API compliance endpoint `GET /v1/compliance/apps/artifacts/{artifact_version_id}`. `id` holds the artifact ID, for example `claude_artifact_abc123`. `version_id` holds the artifact version ID, for example `claude_artifact_version_abc123`. Although the request is addressed by version ID, the field called `id` does not repeat that version ID.